The new Organization settings menu for Claude Team and Enterprise plans arranges its pages under five sections: Organization, Spend, People, Products, and Library. The name of the last section varies. Some organizations see it labeled Plugins, and some see Libraries, in place of Library. Each section is a heading in the menu that gathers a set of settings pages beneath it.